The Usage and Cost Analytics API from Anthropic, available in beta since October 29, 2026, can divide its token usage and cost results into time buckets, meaning intervals over which the figures are reported. Three bucket sizes are offered: daily, hourly, and per-minute. The API serves both Claude Console and Claude Enterprise organizations.